An ML platform engineer wants one menu entry in her Claude apps gateway to be served only by a particular upstream, with no fallback to the others she has configured. Reordering the upstream list would disturb everyone else's traffic.

Model-scoped routing in `gateway.yaml` offers two ways. The first works from the model side: a custom model `id`, meaning one that isn't a built-in Claude model, skips every upstream missing from its `upstream_model:` map.

```yaml
models:
  - id: reserved-opus
    label: Reserved Opus
    upstream_model:
      bedrock-pt: arn:aws:bedrock:us-east-1:111111111111:provisioned-model/abcdef
```

Requests for `reserved-opus` go only to the upstream named `bedrock-pt`. The second way works from the upstream side: an upstream that has a `models` list is tried only for the models on it. A `mantle` upstream must have such a list.